**Which flag on a Managed Agents session makes the agent plan before it acts? I'm porting from the Claude Agent SDK and assume plan mode came along.**

Plan mode isn't something you switch on after the move. It's one of the Claude Agent SDK features that becomes your client's job once Anthropic runs the agent loop in Claude Managed Agents (beta).

You reproduce it with two sessions. The first session does only the planning. The second session then runs that plan. In Python, each one starts with `client.beta.sessions.create()`, which corresponds to `POST /v1/sessions` over HTTP. For a database migration assistant, that means one session that works out the steps and a separate session that carries them out, with your client handling the sequence.